"Imported: Dr. Lee, keynote speaker, bio attached." A conference app's importer sends that as its first reply while it is still collecting two hundred more speaker bios from outside websites.

With async tools on the Claude API, this first reply is a running result, a `tool_result` with `"status": "running"`. Content that reads like a final outcome can lead Claude, on models that support async tools, to treat the call as finished. The fetched bio is also text from a source outside the application's control, which should stay out of the first result.

A better version is short, says the work continues, and names it:

```json
{
  "type": "tool_result",
  "tool_use_id": "toolu_01",
  "content": "Started job 12. The import is still running.",
  "status": "running"
}
```

Claude needs that job ID if another tool accepts one, such as a tool that cancels an import.